# Troubleshooting: the pull request label in Claude Code's agent view

**Applies to:** agent view (`claude agents`), the research-preview screen that lists background Claude Code sessions as rows.

**Normal behavior.** After a session opens a pull request, a linked label shows up at the right edge of its row: `#1234` for a pull request, `!1234` for a GitLab merge request. Sending the session a follow-up does not remove the label, although the rest of the row goes back to live progress.

**Symptom: Claude ran a `gh` command on an existing pull request, but no label appeared.**
For edits, comments, closing and marking ready with `gh`, Claude Code links whichever pull request is named in the command's own output. If the captured output names none, no link is made. The usual culprit is `gh pr merge`, which prints its result only to an interactive terminal.

**Symptom: Claude pushed a branch and the row has no label yet.**
A push, like `gh pr checkout`, makes Claude Code look up the branch with `gh pr view` and link the branch's open pull request. If none existed at push time, the lookup is retried after up to five later `git`, `gh`, `glab` or `curl` commands that run in the same directory. A pull request created afterward, even one Claude creates through the GitHub REST API, is linked once a retry finds it. Commands run in another directory do not trigger those retries.

**Symptom: you want the label as plain text over SSH or in tmux.**
Claude Code emits the link even where it cannot detect hyperlink support, and SSH and tmux are two such cases. Set `FORCE_HYPERLINK=0` to render the label as plain text.